`message_delta`, specifically the last one in a streamed Claude API response, carries the `stop_details` fields of the fallback credit beta: `fallback_credit_token`, which a retry on a fallback model redeems, and `fallback_has_prefill_claim`. The same check is worth running on the retry's own response, because a retry that is refused as well can return a new token.